**Questions and Answers: The Claude Apps Gateway on Google Cloud**

**What is the Claude apps gateway?**
It is a service that an organization hosts itself, in its own Google Cloud project, positioned between Claude Code and Claude on Google Cloud.

**How is it distributed?**
The gateway is shipped inside the `claude` binary, the same one that developers already use.

**How does it know who sent a request?**
Sign-in goes through the organization's identity provider (IdP), with Google Workspace as one example. As a result, a verified identity travels with every request.

**Can it limit which models a team uses?**
Yes. Administrators specify the available models for each IdP group, and the gateway enforces that allowlist on the server side for every request.

**Is an allowlist the only way to steer model choice?**
No. A model default can be used together with an allowlist or in place of one. Anthropic reported that defaults work really well, because most people keep the default and a developer who changes models usually has a reason.

**Can spend caps be changed programmatically?**
Yes. The gateway serves an admin API for spend limits. Caps can be set and changed programmatically, and increases can be scripted, for instance from a ticketing workflow. Spend-limit status can also flow from the Admin API directly into a ticketing system.

**What part does it play in telemetry?**
Claude Code produces OpenTelemetry metrics and events covering usage and estimated cost by skill, plugin, agent and MCP server. These travel over OpenTelemetry Protocol (OTLP) to tools such as Google Cloud Monitoring. The gateway can relay them, which keeps the OpenTelemetry configuration central, and an OpenTelemetry collector is the alternative path.